Developers at a logistics company get new remote machines under `devboxes.example.com` all the time. The sysadmin who restricts Claude Desktop's SSH sessions doesn't want to add each hostname by hand.

A wildcard in `sshHostAllowlist`, the managed setting that limits the hosts a Desktop SSH session can reach, covers them all. Patterns ignore letter case and come in three kinds. A lone `*` matches any host. A pattern like `*.example.com` matches `example.com` itself along with every subdomain. Anything else must match the hostname exactly, and the comparison uses the hostname after `~/.ssh/config` resolution.

```json
{
  "sshHostAllowlist": ["*.devboxes.example.com", "bastion.example.com"]
}
```

With this list in managed settings, sessions can connect to `devboxes.example.com`, to any of its subdomains, and to the exact host `bastion.example.com`. The second entry has no wildcard, so it admits that one hostname only.